**I tried `error_code` on a Claude API stream error in our Java service, copying from a Python snippet, and it won't compile. What's it called?**

In Java, call `errorCode().orElse(null)` on the `SseException` that the SDK throws for an error event, the message the API sends inside a stream when it fails after starting. Every SDK spells the accessor its own way:

- Python: `error_code`
- TypeScript: `errorCode`
- C#: `ErrorCode`
- Java: `errorCode().orElse(null)`
- PHP: `getErrorCode()`
- Go: `ErrorCode()`
- Rust: `error_code()`

An error event can include a code but doesn't have to. Once you have the value, compare it with the code you care about, such as `"enforced_spend_limit_reached"` for the monthly spend cap. These accessors assume the latest SDK version.